**Can Claude rerun my Cypress specs and check the logs itself?**

With the Cypress plugin for Claude, that is what the `cypress-tap` skill does. It drives a Cypress open-mode session through this command:

```
cypress tap
```

Within that session, the skill can run specs, rerun them and wait for fresh results. It can inspect the reporter logs and the command logs. It can also query the app under test, or rewind it, with the DOM being one of the ways it does so. `cypress-tap` is one of six skills bundled in the Cypress plugin, which is listed in the Claude marketplace on claude.com.